**`subscriptions/listen` with `resourceSubscriptions` (MCP)**

`subscriptions/listen` is the request a Model Context Protocol (MCP) client sends to subscribe to change notifications for specific resources under specification version 2026-07-28. The client puts the URIs of the resources it wants to watch in `notifications.resourceSubscriptions`. The request results in a stream, and the server delivers `notifications/resources/updated` on it whenever one of the watched resources changes:

```json
{
  "jsonrpc": "2.0",
  "method": "notifications/resources/updated",
  "params": {
    "_meta": { "io.modelcontextprotocol/subscriptionId": 4 },
    "uri": "file:///project/src/main.rs"
  }
}
```